**HTTP callbacks, fragments and missing error redirects in Claude Platform OAuth**

*Is plain HTTP allowed for a redirect URI? What about `#` fragments? Also, errors never reach my callback when I mistype the URI.*

Claude Platform OAuth (beta) requires HTTPS on redirect URIs, with one allowance: local-development URIs on `localhost`, `127.0.0.1`, or `[::1]` can use HTTP. Fragments are forbidden on every redirect URI, local ones included.

The missing errors are by design. `auth.claude.com` delivers an error to your redirect URI only if the `redirect_uri` you sent matches one registered on your app. With any other value, such as a mistyped one, it doesn't redirect the browser at all, so your callback handler never sees the error.